Anthropic Deputy CISO Jason Clinton identifies two ways that security leaders go wrong when asked to approve agentic AI use cases. Saying "no" produces shadow adoption, which has zero telemetry and generally no off switch. Saying "yes" without controls produces incidents, and he warns that the first serious agent incident at a company will set its AI program back. Both points appear in his article "Zero risk isn't the job: a CISO's guide to agentic AI."